# Process-wide aliasing with `httpx2.alias_httpx()` in the `anthropic` Python SDK 1.x

Version 1.x of the `anthropic` Python SDK moved its HTTP layer from `httpx` to `httpx2`, an API-compatible, maintained fork. One way to adapt a project is to edit imports module by module. The other is a single call, `httpx2.alias_httpx()`, which redirects imports for the entire process: from then on `import httpx` resolves to `httpx2` and `import httpcore` resolves to `httpcore2`. Since every module receives the fork under the old name, no other import has to be rewritten.

The call belongs in the opening lines of the application's entry point:

```python
# the very first lines of the application's entry point
import httpx2

httpx2.alias_httpx()

import httpx  # now the httpx2 module: httpx.Client is httpx2.Client
```

After the third statement, the name `httpx` refers to the `httpx2` module, and `httpx.Client is httpx2.Client` holds.

Order is strict. If anything has already imported `httpx` or `httpcore` when the alias call first runs, it raises `RuntimeError`. That is why the two lines sit above every other import in the entry point. Repetition, by contrast, is harmless: a second call to `alias_httpx()` is a no-op.

The mechanism is reserved for applications. A library must never place the call on its import path on behalf of the people who use it. A library moving to `anthropic` 1.x changes its own imports instead, for example by writing `import httpx2 as httpx` in a module that uses `httpx` only for the SDK.